**Three hundred contracts to review, and the platform is Bedrock**

On most platforms, a Claude Managed Agents (beta) job of this size would go to a server-run background program that moves many agents through phases. An agent hosted on Amazon Bedrock has no such option. What it can do is delegate to a fixed list of agents, because that is the whole ability of `coordinator`, the only `multiagent` type Bedrock accepts. The missing feature is called dynamic workflows, and its workflow runs need the `multiagent_20261001` type, which is available only off Bedrock.